A slow tool call that your code acknowledged immediately with `status: "running"` still owes Claude its actual result. If the loop quit as soon as a response came back with the stop reason `end_turn`, that result would never be sent, so the loop continues as long as the call is running. This is how async tools work on the Claude API, and they need a manual loop because the beta SDK tool runner cannot drive them.